**Before turning off Allow signing in to apps without an API key**

Turning off **Allow signing in to apps without an API key** on a Claude Console organization's Security page affects two groups. Developers who sign in to Claude Code with Console need two things to keep signing in: the **Allow creating new API keys** setting, on the same page, must be on, and each developer must have a role that can create API keys. Users of other apps lose `ant auth login` and lose Console-account sign-in to Claude Desktop. They should use an API key with `ant` and set up Claude Desktop with an API key.